# Bug report and resolution: "Claude agent drops its history" (Java service)

**Reported.** Our Java agent on the Claude API has been working through a migration task for several hours. The latest response reports roughly 4K `input_tokens`. A conversation that long cannot fit in 4K tokens, so we suspect that earlier turns are being discarded.

**Status.** Closed, working as intended.

**Explanation.** The agent uses prompt caching, which lets a request reuse a previously stored prompt prefix. With caching on, the response's `usage` object splits the prompt into three parts, each billed differently:

- `input_tokens` counts only what was neither written to nor read from cache, charged at full price.
- `cache_creation_input_tokens` counts what this request stored in the cache, charged at a write premium of about 1.25×.
- `cache_read_input_tokens` counts what the cache supplied, charged at a reduced rate that depends on the model.

The prompt's true size is therefore:

```
input_tokens + cache_creation_input_tokens + cache_read_input_tokens
```

The 4K figure is the uncached remainder. The rest of the history appears in the cache fields, and adding all three shows that the context is intact.

**Follow-up for the reporter.** Log the read count next to the uncached count. The Java SDK exposes it through method calls on the response:

```java
response.usage().cacheReadInputTokens()
```

Teammates checking the same value from other services should use their own SDK's spelling. Go and C# read `resp.Usage.CacheReadInputTokens`, PHP reads `$message->usage->cacheReadInputTokens`, and Python, TypeScript, Ruby and Rust read `response.usage.cache_read_input_tokens`.